A program inside an NVIDIA OpenShell sandbox picks its own binary path, host and request path, and those strings appear in the same OCSF shorthand log line as the supervisor's verdict. Treating such a line as evidence requires a defence against injected text. The openshell-policy project says the need would disappear if OpenShell supplied the event's structured data, ideally its full OCSF JSON, in `fields` or a dedicated field. Until then, the project in anthropics/claude-quickstarts handles the risk in its own parser, `src/agentpolicy/shorthand.py`.